`device:write:admin` is the Zoom classic OAuth scope described as "View and manage device". The partner-built Zoom plugin for Claude (anthropics/knowledge-work-plugins) lists ten associated APIs in its classic-scopes reference: List devices, Get device detail, Add new device, Change device, Delete device, Assign a device to a user or commonarea, Assign a device to a group, Change device association, Upgrade ZPA firmware or app, and Delete ZPA device by vendor and mac address.